**`/claude-approvals` in Claude Code**

`/claude-approvals [what to change or explain]` is a bundled Claude Code skill that edits, explains, or tunes a Claude Approvals policy file or classifier. The optional text after the name describes what you want changed or explained. Two requirements apply: Claude Code v2.1.331 or later, and feature-flag fetching.

```
/claude-approvals explain this policy file
```